Server-side fallback is not available for Claude Haiku 5.5. This matters because the model has safety classifiers that can end a request with the following value in the response:

```
stop_reason: "refusal"
```

With no fallback on the server for this model, an application calling Claude Haiku 5.5 receives the refusal itself, and its own code determines what happens to that request next.